Failing to find a cache entry within 20 blocks is final for a Claude Messages API request that has only one marker, but not for a request that has two. Take 35 blocks with a marker on the last, and an entry from a previous turn at block 15. The first search comes up empty; with a marker on block 15 as well, checking picks up again at that block and hits. In Claude prompt caching, each explicit `cache_control` breakpoint starts its own lookback window.